After writing her own class to save agent conversations in her museum's in-house datastore, Amara has been testing it by chatting with the agent and eyeballing the saved records. She has no way to know which behaviors she missed.

Her class is an adapter for `SessionStore`, the transcript storage protocol of the Claude Agent SDK for Python. The SDK ships a conformance harness that asserts the protocol's behavioral contracts, for new adapters as well as for copies of the reference ones:

```python
import pytest
from claude_agent_sdk.testing import run_session_store_conformance

@pytest.mark.anyio
async def test_my_store_conformance():
    await run_session_store_conformance(lambda: MyStore(...))
```

The argument is a function that builds her store, `MyStore` here. A passing run proves correctness only. It says nothing about resilience, so Amara still needs to load-test the adapter at her expected throughput before production.